**Theme and fonts of the tres-recon-gaps dashboard**

The tres-recon-gaps dashboard, from the TRES Finance plugin for Claude Code, has a dark financial theme with background `#0d0f12` and surface cards in `#13161b`. It loads three typefaces from Google Fonts: Syne for display text and headings, DM Sans for body and UI text, and IBM Plex Mono for numbers and addresses. If these fonts are unavailable, the page falls back to system-ui.